**Named subagents in Claude Code**

Named subagents are subagents that Claude gave a name at the time it spawned them. In Claude Code, a subagent is a worker that runs in isolated context and returns a summary to the conversation that spawned it. Subagents named in this way have a further ability: they can message each other.